**Setting scan effort in a `/claude-security` request**

Scan effort, which controls how deep a Claude Security plugin scan goes, is set by naming the level in the request that you type at the Claude Code prompt. The levels are `low`, `medium` (the default), and `high`. To scan part of your codebase at `high`:

```text
/claude-security scan my public API code at high
```

To scan your own changes at `high`:

```text
/claude-security scan my branch at high
```